**A custom model name and a smaller set of instructions**

Devraj's platform team exposes models under in-house names, one of them `acme-sonnet-prod`, which Claude Code does not recognize. After an update he notices that requests under that name carry a shorter system prompt, the block of instructions Claude Code sends to the model. He wants the complete one back.

Claude Code 2.1.330 (November 20, 2026) changed how such names are treated. Unrecognized model names containing "sonnet" or "haiku" now use the shorter system prompt, like other unrecognized names. Having one of those words in the name no longer earns the full prompt.

The environment variable `CLAUDE_CODE_SIMPLE_SYSTEM_PROMPT` overrides this:

```
CLAUDE_CODE_SIMPLE_SYSTEM_PROMPT=0 claude
```

Setting it to `0` gives every model the full system prompt, so it affects all of Devraj's names, not only the "sonnet" one.